**Q: I'm new to Managed Agents. How do the agents and vault for the road trip planner quickstart actually get created?**

In the road trip planner from `anthropics/claude-quickstarts`, provisioning is one script, `./agents/setup.sh`. It needs ant 2.0 or later and `jq`. The script first runs:

```bash
ant apply --yes agents environments vaults
```

That command creates the environment, the vault, the reviewer agent and the planner agent from those three directories, and it records their IDs in `claude-lock.json`. The app reads those IDs through `src/lib/resources.ts`.

After the apply step, the script adds the two vendor keys, for the National Park Service and Windy APIs, to the vault as credentials. It skips any credential that the vault already holds.